Five lines cover the imports recommended for a Python MCP (Model Context Protocol) server. The server framework arrives with `from mcp.server.fastmcp import FastMCP`. Input validation uses `from pydantic import BaseModel, Field, field_validator, ConfigDict`. Type hints come from `from typing import Optional, List, Dict, Any`. The remaining two lines are `from enum import Enum` and `import httpx`. Anthropic's mcp-builder skill gives this set as the key imports in its Python MCP Server Implementation Guide.